**Can I delete the Anthropic key once our self-hosted Claude Managed Agents server runs on Foundry? And is the rule the same for our own gateway?**

The server no longer needs it. Whenever `inference.provider` is something other than `anthropic`, meaning `bedrock`, `vertex`, `foundry`, or `gateway`, a Claude API key isn't required. The server then ignores three environment variables: `ANTHROPIC_API_KEY`, `ANTHROPIC_AUTH_TOKEN`, and `ANTHROPIC_BASE_URL`.

The `gateway` value, which sends calls to a model gateway that you run, has the single exception. There the server authenticates with a key or token that your gateway accepts, and you can tell it to read that key from one of those three variables. If you set it up that way, keep that variable, because the server does read it.